Hana manages the finances of a family-owned bakery, and her brother has asked for a quick picture of the business before a meeting tomorrow. She knows which numbers he wants but doesn't want to click through menus to find each one.

With the Intuit QuickBooks Plugin, she can ask Claude for the reports in plain language. The plugin's listing gives these examples: profit and loss, balance sheet, cash flow, trial balance, general ledger, and aging reports for Accounts Receivable (A/R) and Accounts Payable (A/P). A/R is money that customers owe the bakery, and A/P is money that the bakery owes others. Hana might type, "Show me the profit and loss report and the balance sheet," and then ask for A/R aging as a follow-up.